`max_items` is an optional Number argument of the `anthropic_beta_agents` data source in the Anthropic Terraform provider, which is in public beta. It sets the maximum number of items to fetch into the read-only `items` list of Claude Managed Agents agents. If it is unset, all items are fetched, and a value of 0 has the same effect.

```hcl
data "anthropic_beta_agents" "limited" {
  max_items = 25
}
```